Repeated Amazon EventBridge matches for the same object in `review-cases/` are expected with an Amazon S3 Case bucket in Enterprise Frontier Safeguards (beta). They happen because Anthropic may write over an existing Safety Case file, and the closing of the case is one such occasion. A match alone therefore doesn't show that a new case has arrived. Open the JSON file and check `status`, whose `type` is either `open` or `closed`, as in this excerpt:

```json
"status": { "type": "open" }
```